A mobile developer at a birdwatching-app company prefers coding with Claude in a desktop window over a terminal, and he counts on automatic comments on his pull requests. Since the company put Claude Enterprise on its own encryption key, he has had neither.

Only one of the two can come back. With customer-managed encryption keys (CMEK), Claude Code Desktop is off by default, and an owner can enable it for local sessions. The control is on the **Claude Code** page under **Organization settings** in claude.ai, at claude.ai/admin-settings/claude-code. He needs to ask an owner to make that change.

Code Review behaves differently. It is off in a CMEK organization and does not run on pull requests, so the silence on his branches is expected and not a broken integration.